`allowed_tools` in the Claude Cookbook scheduled repository reviewer (Python Claude Agent SDK) holds one scoped grant and two bare ones. The `Read` grant covers only the repository path, so under `permission_mode="dontAsk"` a read outside the repository is denied as a tool error. `Glob` and `Grep` are bare grants that approve the whole tool, and a PreToolUse hook, `deny_reads_outside_repo`, confines them. Because `repo` is absolute, the rendered rule starts with a double slash; with a single leading slash it would match nothing and every read would be denied.

```python
allowed_tools=[f"Read(/{repo}/**)", "Glob", "Grep"],
permission_mode="dontAsk",
```